**Q: Fetching a Managed Agents session over the Claude API: what goes in, what comes out?**

Input is one path parameter, `session_id`, which is a string. It fills the last segment of the beta Get Session route, `GET /v1/sessions/{session_id}`, and it is the only path parameter the endpoint has.

Output is a `BetaManagedAgentsSession` object. That type name is how the API reference labels a Managed Agents `session`, and in the example JSON response the object identifies itself with `"type": "session"`. Its `id` field holds a session identifier, for instance `sesn_011CZkZAtmR3yMPDzynEDxu7` in the example response.